# Two subscription sequences in the Zoom Video SDK for Windows: camera video and shared content

Showing a remote participant's camera and showing their shared content start from different callbacks and different objects. The sequences below follow the Zoom plugin's Windows API reference. In both, `hwnd` is the handle of the window that displays the picture.

**Remote camera video**
1. Wait for `onUserVideoStatusChanged`. Subscribing earlier, in `onUserJoin`, causes Error 2 (Internal_Error) because video may not be ready.
2. Fetch the local user with `sdk->getSessionInfo()->getMyself()`.
3. Walk the user list with `GetCount()` and `GetItem(i)`, skipping the local user.
4. Get the user's `GetVideoPipe()` and confirm that the pointer exists.
5. Confirm that `getVideoStatus().isOn` is true.
6. Only at that point call `user->GetVideoCanvas()->subscribeWithView(hwnd, aspect, resolution)`.

**Remote share**
1. Receive an `IZoomVideoSDKShareAction` in `onUserShareStatusChanged`. This object controls the remote share subscription.
2. If the kind of share matters, `getShareType()` returns a `ZoomVideoSDKShareType`, for example screen or window.
3. Render the share into the window with `subscribeWithView(hwnd, aspect)`, and stop with `unSubscribeWithView(hwnd)`.
4. The action also offers plain `subscribe()` and `unSubscribe()`, a canvas through `getShareCanvas()` (an `IZoomVideoSDKCanvas*`), and a raw share pipe through `getSharePipe()` (an `IZoomVideoSDKRawDataPipe*`).

The two `subscribeWithView` signatures differ. The canvas version used for camera video takes a window handle, an aspect and a resolution, while the share action's version takes only the window handle and the aspect.